**Decision guide: which effort message is Claude Code showing?**

Claude Code runs a model at an effort level, and several runtime messages involve that setting. They look alike but come from three separate causes, so the exact wording decides the next step.

**Does the message mention running out while thinking?**
`The last attempt reached the limit while still thinking` has a direct fix: lower the effort level.

**Does it mention thinking being off or disabled?**
Then the chosen effort level is unavailable while thinking is turned off. Claude Code treats this as a request error, with two wordings:

- `Effort '<level>' isn't available with thinking turned off on this model`
- `effort '<level>' is not supported when thinking is disabled`

In both, the conflict lies between the named level and the thinking setting.

**Does it mention your organization, or call the level invalid?**
An organization can limit the effort level for a model. When it does, Claude Code reports `Your organization limits effort for <model>, so Claude Code is using '<level>' instead of '<level>'`, which names both the level in use and the level it replaced. `API Error: 400 Invalid effort level` belongs to the same topic of organization effort limits, even though its text never mentions an organization.

| Clue in the message | Cause or fix |
| :- | :- |
| "while still thinking" | Lower the effort level |
| "thinking turned off" or "thinking is disabled" | Level unavailable without thinking |
| "organization limits effort" or "Invalid effort level" | Organization effort limits |